Marisol's hotel-lookup server expects an argument to arrive as an HTTP header too. She calls the tool from the MCP Inspector's web client, checks what her browser sent, finds no such header, and considers building a small proxy to add it.

She doesn't need one. Her argument carries the `x-mcp-header` annotation from SEP-2243, which asks a Streamable HTTP client to mirror the value into an `Mcp-Param-*` request header. On a modern (2026-07-28) connection the Inspector does this mirroring itself, in all three of its clients: web, CLI and TUI.

In the web client the headers are added by the Inspector's Node backend, which issues the upstream request. They reach the server even though the browser never sends them. Marisol should look at the Inspector's **Network** tab, which highlights mirrored `Mcp-*` headers, and confirm the connection is modern, because **Protocol Era** defaults to `legacy`.